**What stays the same when a review notices call changes cloud**

When a curl request for Anthropic's compliance review notices moves from `api.anthropic.com` to Claude Platform on AWS or to Google Cloud (Anthropic managed), the host and the authentication change, but the version value does not. All three example requests for the beta List Review Notices endpoint carry the date `2026-10-21`. It is sent in the optional header `anthropic-version`, written as `-H 'anthropic-version: 2026-10-21'` in the AWS, Google Cloud and direct commands alike.